About once every 30 seconds per limit window, a session that keeps receiving 429s during an exceeded window sends a fresh rate-limit update to its stream. The Claude Agent SDK for TypeScript added this repetition in release 0.3.260, so that an application consuming the stream can replace outdated rate-limit information. The message that is emitted again is `rate_limit_event`, and the re-emission depends on the 429s repeating.